**PDF export in Claude Sheets**

PDF export is not available yet in Claude Sheets, the spreadsheet built into Claude that is in beta on Pro, Max, Ultra, Team, and Enterprise plans. A sheet can be downloaded in two formats: as an .xlsx file or as a CSV file. There is also a "Send to" option for continuing the work in another tool. Saving the sheet as a PDF is one of the beta's current limitations.